**I thought the report from `/market-trends` in the claude-agent-sdk-demos research-agent was meant to have seven sections, one per framework topic. Is that how it's laid out?**

Not quite. Seven is the number of parts in the command's Trend Analysis Framework, which lists the topics to research. The report layout is specified separately, under Output Format, and it has four sections:

1. Executive Summary (key trends at a glance)
2. Detailed Trend Analysis
3. Implications and Recommendations
4. Sources and Methodology

This structure is set in `research-agent/.claude/commands/market-trends.md`, the file that defines the `/market-trends` slash command for the research-agent demo in Anthropic's anthropics/claude-agent-sdk-demos repository. The report opens with the summary and closes with its sources and methods.